Sign-in for a Claude Desktop SSH session comes from Desktop, which signs the session in with your Claude account, so the session needs no Claude Code sign-in on the remote machine. That covers the session only. If a hook or script runs `claude`, or you run `claude remote-control` yourself in a shell on the remote machine, sign in to Claude Code there as well. The remote machine keeps that separate sign-in saved until you log out on it.